**Q: Python SDK 1.2.0. If I call `client.beta.skills.delete()`, the Skill's versions stick around as a backup, yes?**

No. In the Anthropic Python SDK 1.2.0, `client.beta.skills.delete()` deletes the Skill together with all of its versions. The change came on August 27, 2026, and it also applied to TypeScript 0.122.0, Go 1.68.0, Java 2.59.0, Ruby 1.67.0, and C# 12.44.0. Review any cleanup code that calls this method before you upgrade.

Those releases brought a second Skills change. The beta Messages type for the container Skill reference, formerly `BetaSkill`, was renamed `BetaContainerSkill`. Update code that refers to the old name.